**New to this. The Claude Cookbook's test data notebook gives me one big string back from Claude. How do I get the separate values for `DOCUMENTS` and `QUESTION` out of it?**

Use a regular expression per variable. In the Python notebook "Generate synthetic test data for your prompt template", `result` is the text returned by the `get_test_data` helper, and `variables` is the set of `{{...}}` names found in your template. Each generated value sits inside a tag named after its variable:

```python
extracted_variables = {}
for var in variables:
    var_match = re.search(f"<{var}>(.*?)</{var}>", result[result.index("<variables>") :], re.DOTALL)
    if var_match:
        extracted_variables[var] = var_match.group(1).strip()
```

The slice means the search covers only the text from the `<variables>` tag onward. Each match is trimmed and saved in the `extracted_variables` dictionary under its variable name.